Once an owner disables Claude Tag read-only mode, it stops refusing manual changes entirely, and it stays that way until an owner enables it again. This matters when the mode was disabled for a single task, such as a change that has no endpoint in the Claude Tag API (a beta for Claude Enterprise organizations only). During that gap the mode blocks none of the edits in claude.ai and Slack that it would normally refuse.